A freelancer has finished several projects and wants the sandbox to lose its lasting access to those folders. One of them was on an external drive that he has since given away.

Anthropic Sandbox Runtime (srt) on Windows (alpha) keeps the write grants on `allowWrite` roots, the directories listed as writable, between sessions. Its `srt-win` helper lists and removes them:

```
srt-win user status
srt-win acl forget <root>
srt-win acl forget --all
```

The first command lists the kept grants, the second removes one root's grant, and the third removes them all. `windows-uninstall` removes them as well. For a kept root that can no longer be located, such as the one on his removed drive, this command drops its record and reports it:

```
srt-win acl forget --all --force
```